At a recruiting agency on a Claude Team plan, consultants keep asking the Owner, Farah, to pass their home-built add-ons along to one or two colleagues. She has become a relay for requests she has no need to see.

The **Skill sharing** setting removes that step. It controls whether members can share skills and plugins they made with specific people in the organization, without involving an Owner. Farah finds it in **Organization settings > Plugins & skills > Policy** and turns it on.

Some Team and Enterprise organizations have a layout in which **Policy** is its own page in **Organization settings**. There the same switch is named **Members can share plugins with each other**. On Enterprise, a member with custom roles also needs the capability **Share skills and plugins with org members** before sharing with people.